Ruben's Python project has an MCP server, and he wants it to offer a tool that turns a document on disk into markdown. In Claude Code, he splits the job into three prompts: context, plan, implementation.

```
> Read the math.py and document.py files

> Plan to implement document_path_to_markdown tool:
1. Create a function that:
- Takes a file path parameter
- Validates the file exists
- Determines file type from extension
- Reads binary data from file
- Leverages existing binary_document_to_markdown function
- Returns markdown string
2. Add appropriate documentation
3. Register the tool with MCP server
4. Add tests

> Implement the plan
```

The first prompt shows Claude the project's patterns and existing functionality, and the second asks for planning, not implementation. After the third, Claude creates the function, updates the necessary files, writes tests and runs the test suite to verify that everything works correctly.